During review of a pull request for a used-bookstore's blurb writer, someone noticed that the Python client had been swapped for its Bedrock counterpart while the model string still began with `claude-`.

On Claude in Amazon Bedrock, served at the `bedrock-mantle` endpoint, model IDs start with a provider prefix, `anthropic.`, and the `model` value must include it. Claude Opus 4.8 is `anthropic.claude-opus-4-8`, and Claude Fable 5.1 is `anthropic.claude-fable-5-1`.

```python
from anthropic import AnthropicBedrockMantle

client = AnthropicBedrockMantle(aws_region="us-east-1")

message = client.messages.create(
    model="anthropic.claude-opus-4-8",
    max_tokens=1024,
    messages=[{"role": "user", "content": "Write a shelf card for a sea novel."}],
)
```

The request body otherwise has the same shape as a Messages API request to the Claude API. Both example models are open to all Amazon Bedrock customers, so the bookstore can use either ID.